**My Claude Code session doesn't load local settings. What are my options for changing the output style?**

Claude Code's `/output-style <style>` command saves to `.claude/settings.local.json`, so it's refused when `local` isn't among the session's setting sources. One fix is to add `local` to those sources (the `--setting-sources` flag in the CLI, or `settingSources` in the Agent SDK) and switch again. The other is to set the `outputStyle` key in a settings file that the session does read, such as `.claude/settings.json` in the project or `~/.claude/settings.json`. If you're using the TypeScript Agent SDK, set `outputStyle` inside the inline `settings` object instead.